**Python: download an image and pass it to Claude**

*Need a working `@tool` for the Claude Agent SDK that takes a URL and returns the image. Using `httpx`.*

Fetch with `httpx.AsyncClient`, base64-encode `response.content`, decode the result to an ASCII string for the `data` field, and take `mimeType` from the response header with `image/png` as the fallback.

```python
import base64
import httpx
from claude_agent_sdk import tool


@tool("fetch_image", "Fetch an image from a URL and return it to Claude", {"url": str})
async def fetch_image(args):
    async with httpx.AsyncClient() as client:
        response = await client.get(args["url"])

    return {
        "content": [
            {
                "type": "image",
                "data": base64.b64encode(response.content).decode("ascii"),
                "mimeType": response.headers.get("content-type", "image/png"),
            }
        ]
    }
```

The handler has to do this download because image blocks carry bytes inline and have no URL field. PNG, JPEG, GIF, and WebP reach Claude as visual input, while other types arrive as a saved file path.